**Q: I'm new to this. Someone relied on a promise and got burned. How does the claim-chart skill break that kind of claim down?**

The matching template is promissory estoppel. In Anthropic's claude-for-legal repository, the claim-chart skill of the Litigation Counsel plugin takes its baseline from Restatement (Second) of Contracts § 90 and lists four elements. There must be a clear and unambiguous promise. The promisee, meaning the person to whom the promise was made, must have relied on it in a way that was reasonable and foreseeable. The promisee must have actually relied, to their detriment. Finally, injustice must be avoidable only by enforcement of the promise. These four are a starting point, so confirm them against your jurisdiction's pattern jury instruction or governing statute before mapping.